**Q: I keep hitting F12 in the Claude task pane in Excel hoping for a console, and nothing happens. How do I see JavaScript errors or network calls?**

F12 isn't built in. The Claude Office add-in runs in an embedded WebView, a browser view hosted inside the Office app, which has no address bar and no F12 of its own. To see JS errors, the network tab or the add-in's debug logs, you attach the host operating system's browser devtools.

The recipe differs by OS. The debug command in Anthropic's claude-for-msft-365-install plugin covers Safari Web Inspector on macOS and Edge DevTools on Windows. On Windows with WebView2, the common case, you right-click inside the task pane and choose Inspect.